Once a full run of the unchanged system exists, token estimates improve, because that run covers all tasks while the initial probe covered two. Anthropic's single-agent-loop-kit skill therefore switches to `estimate.py <flow dir> baseline --reps <r>` for all later runs. At the same point Claude writes down tasks complete, latency, tokens and model calls per task, tokens used beside the earlier estimate, and how far the score moved between reps, a spread the skill calls the noise band. All of these go in `PLAN.md`.